After each renewal call, an account manager named Priya ends up with a page of rough notes, and her inbox holds several customer emails asking for changes. Little of it reaches the place where the product team collects requests, so that record falls behind.

Her company collects those requests in Productboard, a platform for capturing customer feedback, planning features and writing specs. According to the Productboard connector listing in the Claude marketplace, a user can share a customer email or call notes, and Claude logs them as feedback. The stated reason is to keep Productboard current.

For Priya, the step is to share the email or the notes from a call with Claude once the connector is in place. That depends on a Productboard workspace admin having turned on MCP access first, and Claude sees only what Priya can see in Productboard.